**Letting Claude use sites where the user is already signed in**

Thabo books freight through three carrier portals. He is signed in to all of them in his everyday browser and doesn't want to repeat each login inside Claude Desktop's built-in browser. His company uses a third-party (3P) deployment.

Claude Desktop v20.12914.0 (2026-12-31) added `builtinBrowserDataImportEnabled` for this case. It is off by default and needs `builtinBrowserEnabled` on. With both on, users can import another browser's cookies and, from Chrome-based browsers, saved site data. Claude can then use those sites signed in as the user, so it would act in the portals under Thabo's accounts.

Two limits decide whether the setting helps him. On Windows, only Firefox can be imported. The setting also isn't available to organizations that use the Enterprise Admin Console.